**I've already ordered my prompt from stable to volatile. What other caching details tend to get missed in an agent that uses skills and long search results?**

Anthropic's "A guide to the anatomy of effective commerce agents" singles out two. The first concerns skills, the procedures an agent loads when it needs them. Deliver a skill as a tool result and don't append it to the system prompt, so that its body lands in the conversation prefix and is cached along with it. The second concerns cache breakpoints, of which a request allows only a limited number. Roll the newest one forward to the end of each user turn. Every round then reads the accumulated history from cache, including long tool results such as search responses.